High Readiness is the top band in the scoring guide for the readiness matrix in Anthropic's Enterprise AI Transformation Guide. The matrix scores eight dimensions of an organization from 1 to 6 each, and a total of 30-48 points falls in this band. For an organization at High Readiness, the guide's advice is to launch a comprehensive transformation with multiple pilots across functions.